Owen has just taken over demand generation at a software startup. He has a marketing analytics plugin available in Claude but is unsure what kind of question to type first.

The Claude marketplace listing for Funnel, a cross-channel marketing analytics plugin, gives three example questions. The first compares channels over a period: "Compare my spend, CPA, ROAS, and revenue across all my marketing channels in the last 6 months". The second checks progress against goals: "How am I pacing towards my budget and revenue target?" The third links campaigns to sales data: "Which campaigns generated the most HubSpot pipeline?"

Since Owen's team tracks leads in HubSpot, one of the platforms Funnel covers, the third example fits his first week. The listing says users ask questions like these and get the answers right where they do their work.